**Scripting the EFS bucket rollout for one of our customers. What does the AWS CLI call look like in full?**

The Enterprise Frontier Safeguards (EFS) storage stack is deployed with one command, using the template file that the Claude Console gives you:

```bash
aws cloudformation deploy --stack-name anthropic-storage-<RoleDigest value> \
  --region us-east-1 --template-file <this file> \
  --capabilities CAPABILITY_NAMED_IAM \
  --parameter-overrides OrganizationId=... BucketName=... RoleDigest=... UserProfileId=<user profile ID>
```

`RoleDigest` is the 20-character value that makes the stack's role names its own. The trailing `UserProfileId` is there because this bucket serves one customer of a company; leave it off otherwise.

Use us-east-1 unless the Console shows a different region, in which case use that one. A bucket in any region other than the one entered in the Console fails "Test setup".